Keeping vendor names out of the rest of Anthropic's oncall-kit depends on describing each connected tool by its role. Dashboards and time-series fall under `metrics`, a searchable log store under `logs`, and paging with incident history under `pager`. PRs, diffs, CODEOWNERS and deploy history belong to `code`, with `deploys` used when the deploy or release feed is separate. Slack channels receiving alerts and incident chatter are `alert-channels`, and the home of incident records is `incidents`. These seven roles are the capability slots that the `oncall-setup` skill asks Claude to fill.